**I have a Claude Code permission rule for Python commands. Do I need a separate rule for when the output gets written to a file with `>`?**

Not on version 1.0.123 or later, going by what that release added. Claude Code 1.0.123, dated September 23, 2025, made Bash permission rules support output redirections when matching. Its example was this rule:

```
Bash(python:*)
```

which matches a command that redirects its output to a file:

```
python script.py > output.txt
```

A rule written for the `python` command therefore covered the redirected form as well, starting with that release.